SEP-2640, the Skills Extension proposal for the Model Context Protocol (MCP) created 2026-04-23, introduces exactly three protocol methods. `skills/list` enumerates the skills a server serves, `skills/get` returns one skill's entry by URI, and the optional `resources/directory/read` lists the direct children of a directory resource. The extension adds no other methods, no message types and no schema changes. As a Final proposal, it records the design as accepted, and later protocol changes appear in the current specification.